A code review system can uncover something at every step and still be unable to follow up, if its sequence of steps is fixed in advance. Anthropic's case study describes this problem at a company that had its own tools for retrieving git history, locating semantically similar functions and pulling in codebase context, but whose orchestration layer ran them along a rigid flowchart. That was the position of Greptile, which builds AI agents for pull request review, in the period before it moved to the Claude Agent SDK.